A jewelry designer's lawyer is chasing a seller who appears under a handle and turns up on no public register. She can't tell who the business is or how big it might be, and she wonders whether the letter can go ahead on guesswork. The cease-desist skill in the ip-legal plugin of Anthropic's claude-for-legal repository requires counterparty diligence before drafting, and it handles gaps by stating them.

When critical items cannot be answered, for example the entity cannot be confirmed, or size is unknown and the counterparty is not on any public register, the skill has Claude say so and ask: "I can't confirm [entity / size / counsel] from available sources. Do you have this, or should we pause until a paralegal or OC runs the confirmation?" OC means outside counsel. She can supply the information or pause.